Chainguard, Checkmarx, and Rubrik Code Guardian are partner products on Claude Marketplace. Chainguard's listing says it secures the software supply chain and calls it "the trusted source for open source, built for engineers and AI agents." The Checkmarx listing describes Claude-powered agents, built for security and engineering teams, that find, prioritize, and fix vulnerabilities faster. Rubrik Code Guardian, according to its listing, finds the attack paths in code that matter so they can be fixed first.